Across a language-tutoring backend, a dozen Java classes receive Claude's replies piece by piece in the background. Each one passes the same thread pool by hand, and new code keeps forgetting to do so. The lead developer wants to set the pool once at startup.

The client builder in the Anthropic Java SDK has a `streamHandlerExecutor` method for this. It configures globally, for that client, the `Executor` on which handlers for asynchronous streams run, in place of the default per-client cached thread pool:

```java
import com.anthropic.client.AnthropicClient;
import com.anthropic.client.okhttp.AnthropicOkHttpClient;
import java.util.concurrent.Executors;

AnthropicClient client = AnthropicOkHttpClient.builder()
    .fromEnv()
    .streamHandlerExecutor(Executors.newFixedThreadPool(4))
    .build();
```

Each async stream holds one `streamHandlerExecutor` thread until it ends. For that reason, don't pass the same bounded executor to `completionExecutor`, which starts async requests and processes their responses: a few streams could take every thread and delay all other async calls.